**The job's results were gone after lunch**

Marcus, a data engineer, started a script as a background shell job in Claude Code with `claude --bg --exec`, left for an hour, and returned to find neither the row nor a log file.

The output of such a job is temporary. Claude Code keeps the captured output in memory and does not write it to disk. About five minutes after the command exits, the row and its output are cleaned up automatically, so a result has to be read before then.

Three routes lead to the output while it exists. In agent view, the research-preview screen opened with `claude agents`, Marcus can attach to the job's row, or press `Space` to peek without attaching. From his shell, he can run the following with the job's ID:

```bash
claude logs <id>
```